**Choosing a first effort level after dropping budgets**

*Java SDK here. Our budgets were generous, so after moving to adaptive thinking I figured the top effort setting is the fair equivalent. Right?*

Don't derive the level from the budget, generous or not. Once a Claude API request moves from extended thinking (a budget you set) to adaptive thinking (Claude decides how much to reason), depth is controlled by `output_config.effort`. Java and PHP spell it `outputConfig.effort`; C# and Go use `OutputConfig.Effort`.

Begin with Anthropic's recommended effort levels, then run your own evaluations at several levels and compare the results. Effort guides thinking depth without guaranteeing a token count, so a hard ceiling still comes from `maxTokens` in Java (`max_tokens` in the API).